Dispatchers at a moving company watch a terminal while an agent prices hundreds of quotes. They want three kinds of lines: the job began, a stage began, the job ended and how.

In Claude Managed Agents (beta), a job like this is a workflow run, the execution of a program that the agent wrote, and its stages are phases. Three events cover it. In Python, with the dicts `open_runs` and `phase_names`:

```python
case "workflow_run.created":
    open_runs[event.workflow_run_id] = event.name
    for phase in event.phases:
        phase_names[event.workflow_run_id, phase.id] = phase.name
case "workflow_run.phase_started":
    phase_id = event.workflow_run_phase_id
    key = (event.workflow_run_id, phase_id)
    print(f"  Phase: {phase_names.get(key, phase_id)}")
case "workflow_run.status_ended":
    name = open_runs.pop(event.workflow_run_id, event.workflow_run_id)
    print(f"Run ended: {name} ({event.result.type})")
```

The first branch can also print `event.name`. Phase names are keyed by run ID and phase ID together. The fallback to `phase_id` matters because the API doesn't guarantee that `workflow_run_phase_id` matches an `id` in `phases`.